The Claude Agent SDK was Caylent's choice for rebuilding Caylent Accelerate, its agentic delivery system for AWS migrations. Heavier orchestration frameworks added abstraction that Caylent's pipelines didn't need. The SDK instead let the team define agent behavior directly in markdown, which kept orchestration logic in prompts rather than in application code. In the Caylent team's words, that made Accelerate "faster to build, easier to iterate, and simpler to debug."